# Pull Request Description: Add Claude Platform on AWS Clients to the Ruby and PHP Apps

**Summary.** This change connects our Ruby worker and PHP site to Claude Platform on AWS, the Anthropic-operated route to the Claude API through AWS infrastructure. It is a different service from Amazon Bedrock.

**Dependencies.** In both languages an AWS SDK package is installed next to the Anthropic SDK:

```bash
# Ruby worker
gem install anthropic aws-sdk-core
# PHP site
composer require anthropic-ai/sdk aws/aws-sdk-php
```

**Construction.** Each client needs an AWS region and a workspace ID, the value that routes requests to our Claude workspace. Neither has a default. The PHP site passes both explicitly, using named arguments in camel case:

```php
$client = new Anthropic\Aws\Client(awsRegion: '...', workspaceId: '...');
```

The Ruby worker's hosts already export `AWS_REGION` and `ANTHROPIC_AWS_WORKSPACE_ID`, so it takes no arguments:

```ruby
client = Anthropic::AWSClient.new
```

Either style is valid in either language. Ruby's explicit form is `Anthropic::AWSClient.new(aws_region: "...", workspace_id: "...")`, and PHP's environment form is `new Anthropic\Aws\Client()`.

**Notes for reviewers.**

1. The capital `AWS` in the Ruby class name is intentional. Changing it to `AwsClient` raises a `NameError`. Casing is inconsistent across SDKs, so other repositories are no guide: Python has `AnthropicAWS`, TypeScript has `AnthropicAws`, and C# has `AnthropicAwsClient`.
2. The model setting is `claude-sonnet-5-6`, with nothing in front of it. An `anthropic.` prefix belongs to Amazon Bedrock model IDs, whereas Claude Platform on AWS expects the same bare strings as the first-party API, `claude-opus-5-6` being another example.